**One of our tools passes a token as `?api_key=...`. Can the self-hosted Agent Proxy mask it?**

In the check it sends to Anthropic, yes, on a best-effort basis. List the parameter name in `SELF_HOSTED_AGENT_PROXY_REDACT_QUERY_KEYS`, and Anthropic's check sees that parameter with the value `redacted-by-agent-proxy`. The host keeps getting the real token, as does your request hook (the optional program that blocks or answers requests ahead of the check).

The setting leaves request paths untouched, and it doesn't cover the GitHub traffic the proxy relays. For a request addressed to one of Anthropic's own hosts, the true value still reaches Anthropic or the provider serving that site.